A clinic's office manager tried each option in the dropdown of her email assistant, one after another, and every message failed. She forwards the errors to Ravi, the cloud engineer, whose LLM gateway forwards requests to Google Cloud Vertex AI.

Ravi's gateway uses `gateway_api_format: vertex`. In that format, as with `bedrock`, Bedrock direct, and Vertex AI direct, the add-in uses a built-in model list, so Claude for Outlook shows the model menu even when every model in it fails.

He makes two checks. First, at least one of the models in the menu must be enabled in the account or project that serves the requests. Second, because a gateway is involved, it must route that model's ID; this check applies only on gateways. Once both are true, the office manager chooses that model in the menu.